**Q: Before I pitch this to my team, what does the finished deliverable from /email-sequence in Anthropic's Marketing plugin contain?**

The `email-sequence` skill specifies six sections. First is a sequence overview table with columns for number, subject line, purpose, timing, primary CTA (call to action) and condition. Full email drafts come second, each with subject line options, preview text, purpose, body copy, CTA, timing and segment notes. Third is a text-based flow diagram showing the email flow, branching paths and exit points. Branching logic notes follow, summarizing all conditions, exits and suppressions in a reference list. The last two sections are A/B test suggestions and metrics to track.